A concert-listings aggregator has Claude both search for shows and open venue pages. Its developer, adopting the newer web tools, starts sketching setup for two sandboxes, one for each tool, on the assumption that something has to host the code that sifts results.

None of that setup is needed. The `_20260209` and later versions of web search and web fetch on the Claude API filter search results with internal code execution, a feature called dynamic filtering. Whenever it runs, the API provisions code execution for the request automatically, and the two tools share a single execution container. The request's `tools` list can hold just the web tools, with no `code_execution` entry.

If the aggregator adds a `code_execution` tool anyway, it has to be `code_execution_20260120` or later. The API rejects older code execution versions when they appear alongside these web tool versions.